Interrupted calls are a normal condition for MCP servers behind an MCP tunnel in Claude Enterprise. Any call in progress can fail when the tunnel client's connections close, and those closures happen routinely at any time of day. The member or Claude then has to send the failed call again. A long call has more risk, so make long-running tools safe to call more than once.